Access to the Admin API's Claude Academy enrollments endpoint depends on two conditions. The organization must be a Claude Enterprise organization, since no other kind can use the endpoint. It must also not have HIPAA readiness enabled, because the endpoint isn't available to organizations that do. The endpoint lists enrollments, each of which is one member's record in one course on Claude Academy, Anthropic's site of courses on using Claude.